**Q: I keep burning through my Claude limit. Drop to a smaller model?**

Try lowering effort before you do that. Effort is the setting in Claude's model menu, next to the send button, that signals how hard the model should work, and it affects how many tokens (small units of text) a task uses. Reducing it changes the cost while leaving the model's judgment and reasoning intact, and Claude takes a quicker, more direct pass. Switching to a less capable model, for example from Opus to Sonnet, changes two things at once: the cost and the capability. That makes effort the first lever to pull when you want your usage limit to last longer.